The cash-flow-snapshot skill in Anthropic's Small Business plugin sets its confidence band with this formula:

```
band_pct = weighted_avg_stddev_days / avg_payment_lag_days
low  = net_cash × (1 − band_pct)
high = net_cash × (1 + band_pct)
```

Here `band_pct` is the weighted average standard deviation of payment lag in days, divided by the average lag in days, and `net_cash` is inflows minus outflows. The skill rounds `band_pct` to one decimal place and caps it at ±50%, since higher variance means the data is too thin to model and should be flagged instead.